**When Claude "tests" my app in the desktop simulator pane, is it really interacting with it, or only launching it for me to check?**

It interacts with it. In the iOS Simulator pane of Claude Code Desktop, a public beta feature on macOS that shows your app running in Apple's iOS Simulator, Claude installs the app, taps through it, and reads the screen to verify its own changes while you watch. Expect a possible prompt at the start: the first time Claude uses a simulator device, meaning a simulated iPhone or iPad, the desktop app might ask you to allow it.